Where a managed identity token comes from depends on the Azure service hosting the workload. On App Service, Functions or Container Apps, a workload federating with the Claude API calls the service whose URL is stored in `IDENTITY_ENDPOINT`. On a VM or VM Scale Set, it calls IMDS, the Azure Instance Metadata Service. Both requests identify the shared Claude API audience the same way: take the client ID of the audience app registration, prefix it with `api://`, and send the result, `api://<APP_ID>`, as the `resource` parameter.